The "Add to memory" button submits a memory import in Claude. After the text exported from a previous AI provider is pasted into the import flow's text box and the button is clicked, Claude extracts key information and stores it as individual memory entries. Those entries can be reviewed in the memory panel. Memory imports are experimental and still in active development, so Claude may not always successfully incorporate imported memories.